A finance team that wants to settle Claude API charges by something other than a card has that possibility when the organization is an enterprise customer. Enterprise customers can set up invoicing or arrange different payment methods. For an individual developer or a small team on a standard account, the accepted form of payment is a major credit card.